**A polling worker that the connection check misses**

The connection check for a Claude Managed Agents (beta) self-hosted environment looks for a `workers_polling` value of at least 1 in the environment's work stats. On Claude Models on Google Cloud (Anthropic managed), where you write the worker yourself, a worker can poll and still go uncounted if it omits an identifying header. Assign it an ID shared with no other worker, and send that unchanged ID with every poll in `Anthropic-Worker-ID`.